**Decision guide: which Zoom Phone scope goes with this call?**

Endpoint names in Zoom Phone do not always predict their granular OAuth scopes. The answers below follow the granular scopes reference shipped with the oauth skill of the Zoom plugin for Claude, in anthropics/knowledge-work-plugins.

**The call works on a Dial by Name Directory.** Choose by action: `phone:read:directory` lists users, `phone:write:directory` adds users and `phone:delete:directory` deletes them, each ending in `:admin` or `:master`. Whether the call targets the general directory or a site's directory makes no difference, because the site-specific list, add and delete endpoints use the same scopes.

**The call reads fax logs for one extension.** "Get extension's fax logs" lists three options: `phone:read:list_fax_log`, `phone:read:list_fax_log:admin` and `phone:read:list_fax_log:master`.

**The call reads fax logs for the account.** "Get account's fax logs" lists only `phone:read:list_fax_log:admin` and `phone:read:list_fax_log:master`. There is no unsuffixed version.

**The call fetches the details of a fax log.** "Get fax log details" also takes `phone:read:list_fax_log:admin` or `phone:read:list_fax_log:master`, with no unsuffixed form. It does not use the `fax_log` resource.

**The call downloads the fax itself.** "Download fax file" is the endpoint that uses `fax_log`: `phone:read:fax_log`, `phone:read:fax_log:admin` or `phone:read:fax_log:master`.

**The call asks which firmware can be updated.** "List updatable firmwares" needs `phone:read:list_firmwares:admin` or `phone:read:list_firmwares:master`. The firmware update rule scopes, such as `phone:read:list_firmware_update_rules`, are separate from it.